A Claude Security plugin scan sometimes reads the entire tree as a single component instead of the component matrix, which still covers everything but at a coarser grain. That happens when the inventory's partition is set aside: it gave no answer (`"inventory-failed"`), it answered with nothing (`"empty-partition"`), or its answer would have credited coverage it never named (`"incomplete-partition"`, with rejections listed in `coverage.inventoryRejected`). The report learns which case applied from `coverage.inventoryFallback`.